# The span name `anthropic.sessions.events.send`

`anthropic.sessions.events.send` is the OpenTelemetry span name for a Claude API request that sends session events. It shows the naming rule for request spans from both the Claude API and the Anthropic SDK: start with `anthropic.`, append the method's path in the API reference, replace slashes with dots, and leave out `beta`. These SDK calls all produce spans with that name:

```
client.beta.sessions.events.send()
client.Beta.Sessions.Events.Send()          // C#, Go
client.beta().sessions().events().send()    // Java
$client->beta->sessions->events->send()     // PHP
client.beta.sessions.events.send_()         # Ruby
```